A product owner without an engineering background can still get a requirements and design spec out of Claude. Access to Claude is the only infrastructure involved. Two things must exist beforehand: an intent.md file describing the request, and skills that capture the organization's policies on brand, security, compliance and UX. With those in place, the team has met the starting conditions for the requirements and design play of the AI-native SDLC playbook from Claude Academy.